A freelance programmer has taken a job building software that sits in Zoom calls and writes them down. Before estimating the work, he wants to know which areas of Zoom development it touches, so he does not read the whole documentation tree.

In the partner-built Zoom plugin for Claude, the "Transcription Bot (Linux)" guide lists three skills as needed. The primary one is meeting-sdk/linux, which covers the headless meeting bot itself. The second, zoom-rest-api, is used to get meeting details and OBF tokens, the tokens that let the bot join external meetings. The third, zoom-oauth, handles JWT token generation for SDK authentication.

The list matches the build. The JWT authenticates the Meeting SDK, the OBF token comes from a REST API call and goes into the join parameters, and the Linux SDK work joins the meeting and captures audio.